**How do I actually make a call with the Anthropic C# SDK? I'm new to it and don't know what goes in or comes out.**

You build an instance of a `Params` class, which holds the request's fields, and hand it to the matching client method. When the Claude API replies, the SDK deserializes the response into an instance of a C# class. Creating a message shows the pattern: `client.Messages.Create` accepts a `MessageCreateParams` and gives back a `Task<Message>`, which you await.

```csharp
using Anthropic;
using Anthropic.Models.Messages;

AnthropicClient client = new();

MessageCreateParams parameters = new()
{
    MaxTokens = 1024,
    Messages = [new UserMessageParam { Content = "Hello, Claude" }],
    Model = Model.ClaudeOpus5_6,
};

var message = await client.Messages.Create(parameters);
```

Here `message` is a `Message`, and you can loop over its `Content` blocks.